**Worked example: from an objective to a paused campaign with Adspirer**

Suppose a marketer at a software company wants more product demos and uses the Adspirer Ads & Performance Marketing Agent, a plugin on the Claude marketplace. The steps below follow what the plugin's listing says the agent does.

**1. State the goal in conversation.** Adspirer creates campaigns through conversation rather than dashboards. The marketer types the objective that the listing uses as its example: "more demos under a $50 cost-per-lead". The agent turns that objective into well-structured campaigns.

**2. Review before launch.** New campaigns start paused. The listing says that the user sets the strategy and approves the moves, so nothing goes live without the marketer.

**3. Work on keywords and budget.** The agent handles keyword research and match types, which govern how closely a search must fit a keyword. It harvests the search terms that convert. It prunes the negative keywords, ASINs (Amazon's product identifiers) and placements that drain budget. It also manages bids and budget pacing, meaning the rate at which a budget is spent, and shifts money toward what converts.

**4. Work on audiences and creative.** According to the listing, Adspirer builds lookalike audiences, which are people who resemble an existing group, as well as custom audiences. It refreshes ad copy and creative, and it catches creative fatigue early. Creative fatigue is the drop in response to an ad that people have seen too often.